A researcher at an agricultural cooperative has field records to bring into her mapping platform, questions to ask of them, and results to take back out. She is checking whether Claude would have functions for each stage, and she wants the exact names for her notes.

CARTO's listing in the Claude marketplace includes six tools for queries and data handling:

```
execute_query
execute_async_query
explore_data
import_data
export_data
export_activity_data
```

Two names refer to queries, `execute_query` and `execute_async_query`. The other four refer to exploring, importing and exporting: `explore_data`, `import_data`, `export_data` and `export_activity_data`. CARTO says that queries made through the CARTO MCP Server run in the customer's connected data warehouse or lakehouse, such as BigQuery or PostgreSQL, and that Claude operates with the user's existing permissions. Her queries would therefore run in the cooperative's own connected system.